A tech lead at a furniture seller wonders what a new Claude Code add-on will actually do on his team's laptops. Must everyone memorize what to type? Does it execute programs that it brought along?

For commerce-builder, the Claude Code plugin in the anthropics/commerce-agents repository, neither is the case. Its six skills and its four commands all load when a conversation matches their description, so nobody has to recall a name first. A command can also be typed directly, for example `/author-commerce-evals`. While a command runs, it reads the reference repo, meaning commerce-agents itself, which may be the current checkout, a local clone, or a fresh one. The plugin runs no code of its own. The lead can therefore tell his team to describe their task in conversation, or to type the command when they already know which one they want.